**Worked example: surveying an unfamiliar site with Firecrawl**

A developer working in Claude Code wants to learn what a documentation website contains and what the wider web says about the same topic. She has just installed the Firecrawl plugin, a web scraping, crawling and search plugin from the Claude plugin marketplace.

Her first action is signing in. After installation, the plugin's setup step is to run `/mcp`, through which she signs in to Firecrawl in her browser.

```
/mcp
```

Next she wants an inventory of the documentation site. The map command discovers all URLs on a site, so she runs it to see which addresses exist.

```
/firecrawl:map
```

Her second question reaches beyond that one site, so she turns to the search command. It searches the web and gives back scraped results, meaning content extracted from web pages.

```
/firecrawl:search
```

The last consideration is the form of the output. Firecrawl can return results in five forms: markdown, HTML, screenshots, links, or structured data that matches a custom schema, where a schema defines the shape the data must follow. Markdown would serve if she wants clean text to read, and screenshots would show how pages look. If she wants the same fields from every page, structured data matching her own schema is the fitting choice.